Before a quarterly cleanup, a developer at a catering marketplace goes looking for an endpoint that reports how often each uploaded instruction bundle was sent along with calls to Claude. She wants to see whether the menu-costing bundle is still in use.

The bundles are Agent Skills, uploaded through the Skills API (`/v1/skills`), and usage analytics are not currently available through that API. The record has to come from the marketplace's own software. Application-level logging is the approach: at the point where the app assembles a Claude API request, it writes a log entry listing the Skills included. After that logging has run for a while, she can count how many requests included the menu-costing Skill. The log shows inclusion in requests, and it feeds the ongoing monitoring of each deployed Skill.